Filling in short listing blurbs for a second-hand record shop is simple work, and the owner wants Claude to spend less on it. The C# developer scrolls through the properties of `MessageCreateParams` looking for a setting that says how hard the model should try, and finds nothing at that level.

The setting is the effort parameter, and the Claude C# SDK nests it inside `OutputConfig` instead of exposing it as a top-level property. The levels are `Effort.Low`, `Effort.Medium`, `Effort.High` and `Effort.Max`. For the blurbs, the request includes:

```csharp
OutputConfig = new OutputConfig { Effort = Effort.Low },
```

A more demanding job in the same shop could use `OutputConfig = new OutputConfig { Effort = Effort.High }` instead. Combining effort with `Thinking = new ThinkingConfigAdaptive()` gives control over the balance of cost and quality.